Kenji follows the Claude Cookbook's chief of staff example and gets confused. The setup code lists a tool called `Agent`, yet the log of the final run prints `Using: Task()` at the moment work is handed to a specialist. He suspects a misconfiguration.

Both names refer to the same tool. In the Python Claude Agent SDK, the Agent tool lets a main agent delegate to subagents, each with its own instructions, tools and context. It was named `Task` before claude-agent-sdk 0.2, and the old name is still accepted. A `Task()` line in that log is therefore subagent delegation. The current name goes in `allowed_tools`:

```python
from claude_agent_sdk import ClaudeAgentOptions

options = ClaudeAgentOptions(
    model="claude-opus-5-5",
    allowed_tools=["Agent"],
    cwd="chief_of_staff_agent",
    setting_sources=["project", "local"],
)
```

Each subagent is defined by a markdown file in `.claude/agents/`, such as `financial-analyst.md`.